To shelve an outdated layout note, the developer of a choir's newsletter tool reads it, saves a copy under a new name and then deletes the original. That is three calls, and a crash in the middle leaves a duplicate.

One update does the job in a Claude Managed Agents memory store (beta). The update call modifies a memory by ID and accepts a new `content`, a new `path`, or both. Changing the `path` is a rename. This Python call passes only `path`, moving the memory `mem` in `store` to an archive location:

```python
client.beta.memory_stores.memories.update(
    mem.id,
    memory_store_id=store.id,
    path="/archive/2026_q1_formatting.md",
)
```

To reword the note in the same step, for example marking it as superseded, add a `content` argument next to `path`.